An author might reason that length is free when a file is only read on demand. That reasoning stops holding once Claude loads the file: its tokens then vie for space with the conversation history, the system prompt, other Skills' metadata and the request being handled. Conciseness therefore still matters for `SKILL.md`, the instruction file of an Agent Skill. The underlying principle is to regard the context window as a public good that the Skill shares with everything else Claude needs.